# Questions and answers: channel updates and workspace updates in the Claude Tag API

**Who can use the API?** Only Claude Enterprise organizations. The Claude Tag API manages Claude's settings in Slack and has beta status, with the beta header `experimental-claude-tag-2026-10-21`.

**How do the two kinds of update differ in the Python SDK?** They use different resources and different IDs. A channel is addressed by its `slch_` ID. A workspace is addressed by its `slws_` ID, available from List Slack Workspaces.

```python
import anthropic

client = anthropic.Anthropic()

channel = client.beta.organization.claude_tag.slack_channels.update(
    "slch_011CZkZmRt4vNq8sHbYw2KdX",
    settings={"enabled": False},
)

workspace = client.beta.organization.claude_tag.slack_workspaces.update(
    "slws_011CZkZnWa7xPc3uJfZe5LgT",
    settings={"guest_policy": {"type": "restrict"}},
)
```

**What does the first call do?** It turns Claude off in that one channel.

**Must the channel request repeat every existing setting?** No. Send just the settings to change, and the rest remain as they were.

**What does the second call do?** It sets the workspace's guest policy, the rule for Claude's conduct when a Slack guest is present, to `restrict`. Claude then doesn't answer while a guest is in a channel. Changing this policy can end running sessions in the channels that inherit it.

**Which channels does a workspace change reach?** All those that don't set their own value for that setting.

**Do a channel's instructions replace the workspace's?** They don't. Instructions are the exception to the usual rule, and a channel adds its own to those of the workspace.

**Is the field name the same in every language?** The `enabled` setting is written `Enabled` in C# and Go.